Reviewing a vendor contract, an architect named Haruka reads the claim that "MCP rules require top-tier SDKs to keep a year of older protocol versions working." She wants to confirm this before relying on it.

The idea comes from SEP-2596, the Model Context Protocol's feature lifecycle and deprecation policy, created 2026-04-17, but it was not adopted there as a rule. SEP-2596 suggests requiring Tier 1 SDKs to support every revision released as Current within a trailing window at least as long as the twelve-month deprecation floor. That would stop SDK users from upgrading past a feature's Deprecated marker without seeing it. The suggestion appears among the SEP's open questions, intended for an amendment to SEP-1730, the SDK tiering system. Haruka should check whether such an amendment exists and not cite SEP-2596 as the requirement.